Cloud platforms offer Claude alongside the first-party Claude API, so a developer has two ways to reach it. The cloud route runs through AWS, Google Cloud or Microsoft Azure. Four considerations guide the choice between a cloud platform and the first-party API: infrastructure, feature availability, compliance requirements and pricing preferences.